**What comes back after archiving**

While sketching error handling for an internal dashboard, Priyanka assumed that putting away an agent session on Amazon Bedrock would return an empty acknowledgment. Her draft code discards the response and notes "nothing to parse."

The Archive Session endpoint for Managed Agents on Amazon Bedrock (`POST /anthropic/v1/sessions/{session_id}/archive`, beta) returns a full object. Its type is `BetaManagedAgentsBedrockSession`, which represents a Managed Agents `session` on Amazon Bedrock. In the JSON of a 200 response, the object identifies itself through its `type` field, shown here with two neighbors from Anthropic's example:

```json
{
  "id": "sesn_011CZkZAtmR3yMPDzynEDxu7",
  "title": "Claim 2291",
  "type": "session"
}
```

Priyanka changes her handler to parse the body, check for `"type": "session"`, and show the returned `id` and `title` in the dashboard's confirmation message.